**Worked example: extending regulatory monitoring in Claude for Legal**

Suppose a legal team uses the regulatory-legal plugin from Anthropic's Claude for Legal repository and wants more monitoring. The team has three routes: use what ships, write an agent, or test a community skill.

**Route one: what already ships.** For an immediate look, a lawyer types the following command, which checks regulatory feeds now and reports what is new:

```
/regulatory-legal:reg-feed-watcher
```

For recurring coverage, the plugin includes the reg-change-monitor agent. It has no slash command and runs as a scheduled sweep of the regulatory feeds with a materiality filter.

**Route two: a new agent.** If the team wants a scheduled agent of its own, it writes a markdown file containing scheduling frontmatter and the system prompt. A matching cookbook directory is added only if headless deployment is wanted:

```
<plugin>/agents/<name>.md
managed-agent-cookbooks/<name>/
```

Here `<plugin>` would be `regulatory-legal`, and `<name>` is the same in both paths.

**Route three: a community skill.** Should the team find a skill that someone else has written, it tests the skill in its own environment with `/legal-builder-hub:skill-installer`. Installation is not automatic. The hub first runs `/legal-builder-hub:skills-qa`, as it does for every skill, and scores it against the Legal Skill Design Framework: nine design parameters, three legal failure modes and a trust-surface check. A skill that fails is rejected.

On any route, the resulting outputs are drafts for attorney review.